A Compliance Access Key (`sk-ant-api01-...`) can read the Activity Feed of Anthropic's Compliance API when it carries the `read:compliance_activities` scope. An Admin API key (`sk-ant-admin01-...`) is the other accepted key type, and the same scope requirement applies to it. The key goes in the `x-api-key` header, accompanied by `anthropic-version: 2026-10-21`.

```bash
curl --fail-with-body -sS \
  "https://api.anthropic.com/v1/compliance/activities?limit=1" \
  -H "x-api-key: $ANTHROPIC_COMPLIANCE_ACCESS_KEY" \
  -H "anthropic-version: 2026-10-21"
```